**Q: Where do I find more detail on manifest fields and security when using the build-mcpb skill?**

The build-mcpb skill, part of the mcp-server-dev plugin in the anthropics/claude-plugins-official repository, ships two reference files for building MCPB bundles, which are local MCP servers packaged with their runtime. The first, `references/manifest-schema.md`, is the full field reference for `manifest.json`. The second, `references/local-security.md`, covers path traversal, sandboxing and least privilege.

The skill describes the security file as "mandatory reading, not optional". Its reason is that MCPB enforces no permissions and the server runs with full user privileges, which leaves path validation and spawn allowlisting to the developer.